**Q: How much cheaper is Claude Mythos 5.2 than Claude Mythos 5, if at all? Cached reads too, please.**

Input and output tokens each cost 20% less, and prompt cache reads cost 80% less. In USD per million tokens:

- **Input:** $8 on Claude Mythos 5.2, down from $10 on Claude Mythos 5.
- **Output:** $40 on Claude Mythos 5.2, down from $50.
- **Prompt cache reads:** $0.20 on Claude Mythos 5.2, down from $1.

A workload of 10 million input tokens and 1 million output tokens, with no caching, comes to $120 on Claude Mythos 5.2 and $150 on Claude Mythos 5. Cache read prices vary by model, so don't reuse these for other models. Claude Mythos 5.2 is available only to organizations verified through Anthropic's verification programs.